**Q: Claude 3 handled parallel tool calls from day one of general availability, right?**

No. Anthropic's announcement of May 30, 2024 named this as a limitation: "Our Claude 3 models are currently unable to support parallel tool calls." The statement describes the Claude 3 models as of that date, when tool use, Claude's ability to interact with external tools and APIs, became generally available on the Anthropic Messages API, Amazon Bedrock, and Google Cloud's Vertex AI. Features that did ship with that release included tool use with streaming, forced tool use, and support for image inputs.